**Code audit for `predecessor_missing` and `predecessor_reordered`**

`predecessor_missing` and `predecessor_reordered` are preserved thinking chain-check kinds on the Claude API, raised when a replayed `thinking` block was removed from the middle or re-ordered. Places to audit:

- filters on `type == "thinking"`
- serializers that drop unknown block types
- serializers that skip empty `thinking` blocks
- a hand-rolled stream parser that loses the `signature_delta`
- strip-and-retry logic that keeps no record

One near miss fails differently: a serializer that keeps the block but omits its empty `thinking` field gets a 400 instead.